A law firm that keeps its matters, contacts, tasks, time and billing in MyCase may want to reach that practice data from the AI workspace where its people already work. MyCase is 8am's legal practice management software, and the Claude marketplace carries a plugin that links it to Claude for looking up and updating those records. The plugin is called 8am MyCase. Updating records through Claude requires the Advanced MyCase plan.